**Auto memory and project memory under the HIPAA configuration**

Auto memory in Claude Code and project memory in Cowork are both available and covered under Anthropic's Business Associate Agreement (BAA) when a Claude Enterprise organization has the HIPAA configuration applied. That configuration is the organization setting that brings local Claude Code and Cowork sessions under the BAA. The memory is kept on the member's computer, where it remains until someone deletes it, and it is not synced to the member's account.